`output_config` is where effort goes in a Python SDK call to Claude Sonnet 5.6; it does not go inside `thinking`. A Claude Sonnet 4.6 request with `max_tokens=16000` and `thinking={"type": "enabled", "budget_tokens": 10000}` becomes:

```python
client.messages.create(
    model="claude-sonnet-5-6",
    max_tokens=16000,
    thinking={"type": "adaptive"},
    output_config={"effort": "medium"},
    messages=[{"role": "user", "content": "..."}],
)
```

The `max_tokens` value and the messages carry over unchanged. Here `medium` is a starting level for testing, since budgets have no fixed mapping to effort levels.